**Vocabulary for the single-profile path in Enterprise Frontier Safeguards**

Five terms recur when a platform on Claude Platform covers its entire application with one user profile for Enterprise Frontier Safeguards (EFS).

**Question about end users.** The question that decides whether this path is open to you. Answering No is one of two conditions. The other is that you hold the key and bucket.

**Key and bucket.** Holding them is the second condition, and they also limit where the profile belongs: use the user profile with that key and that bucket, and with no others.

**Eligibility check and eligibility mark.** Two EFS steps that drop away on this path. A platform that meets both conditions performs neither of them.

**Whole-application user profile.** The one profile that needs Anthropic's approval for the full application. If no approved profile exists yet, its origin depends on the Claude Console. When the Console asks about end users and you answer **No** with EFS selected, it creates or selects the profile. That profile is marked as non-promptable, and the marking doesn't replace approval, so you still wait for Anthropic to approve it. When the Console never asks, you create an `application` user profile yourself and request EFS approval for it.

**`anthropic-user-profile-id`.** The request header that carries the profile's ID:

```
anthropic-user-profile-id: <user profile ID>
```

Every request includes it, and the requests go through the workspace that has EFS on.

These terms describe the path on Claude Platform. On a cloud platform, including Claude Platform on AWS, ask your account team before you create any user profiles.